# Plugin marketplace policy from Claude Desktop and other hosts

Two Claude Code settings govern plugin marketplaces: `strictKnownMarketplaces` is an allowlist and `blockedMarketplaces` is a blocklist. Both can arrive as parent settings, the settings an application passes when it starts Claude Code, on fleets whose managed settings include `parentSettingsBehavior: "merge"`. Both pass the parent-settings filter even with all five `allowManaged*Only` locks turned on, and both need Claude Code v2.1.282 or later for this behavior. They combine with administrator policy differently.

**The allowlist is a fallback.** Claude Code honors a parent's `strictKnownMarketplaces` only when the winning managed source, the highest-priority one on the machine, doesn't set that key. An organization that restricts marketplaces should therefore set `strictKnownMarketplaces` in the winning managed source instead of leaving the choice to whichever host launches the session.

Claude Desktop is one host that uses this path. Version 2.16120.0 or later sends a `strictKnownMarketplaces` allowlist when its managed configuration turns user-added plugin marketplaces off.

**The blocklist is additive.** A parent's `blockedMarketplaces` is combined with any blocklist a managed source already sets. Adding entries to a blocklist can only restrict further, which is why it passes.

The fallback rule is shared by two keys outside plugins. A parent's `availableModels` list is honored when the winning managed source has no model list, and on Claude Code v2.1.285 or later a parent's `allowedProviders` list of API providers is honored when the winning managed source has none. A fleet that limits models or providers sets those keys in the winning managed source as well.